Links that come back from an event venue's floor plan tool point at an internal machine name and port. The server assembles its own address from each incoming request, and the developer is tempted to patch the links with string replacement.

The requests travel through an MCP tunnel in Claude Enterprise to this Model Context Protocol (MCP) server, and they don't carry the public address in the places the server looks. `Host` holds the host and port of the route's internal URL, for example `docs-mcp.example.corp:8080`. The tunnel's proxy removes `Forwarded`, `X-Forwarded-*`, `X-Real-IP`, and similar headers, and adds no forwarding headers.

The fix is a setting on the server. When a server builds its public URL from `Host` or forwarding headers, set the tunnel hostname in that server's configuration so that it stops relying on those headers.